**Is Remember written entirely as shell scripts?**

No, it uses both Python and shell. The Remember plugin, which provides continuous memory for Claude Code, includes a Python-based processing pipeline that handles three jobs: extraction, summarization and consolidation. Shell scripts sit alongside that pipeline and handle orchestration, meaning the coordination of those processing steps. The scripts have locking and cooldowns built in. In short, the memory processing itself is in Python, and the shell scripts orchestrate it.